# Design note: a model allowlist for a schema-driven service

**Problem.** Our invoice reader lets each tenant pick a Claude model. It depends on structured outputs, the Claude Platform feature that makes Claude's JSON follow a JSON Schema, so the picker should offer only model IDs that support the feature.

**Decision.** We keep the supported IDs in our own configuration file, split into two groups:

```json
{
  "claude_4_series": [
    "claude-haiku-4-5-20251001",
    "claude-sonnet-4-6",
    "claude-opus-4-5-20251101",
    "claude-opus-4-6",
    "claude-opus-4-7",
    "claude-opus-4-8"
  ],
  "other_supported": [
    "claude-haiku-5-5",
    "claude-sonnet-5", "claude-sonnet-5-5", "claude-sonnet-5-6",
    "claude-opus-5", "claude-opus-5-5", "claude-opus-5-6",
    "claude-mythos-preview",
    "claude-mythos-5", "claude-mythos-5-1", "claude-mythos-5-2",
    "claude-fable-5", "claude-fable-5-1", "claude-fable-5-2"
  ]
}
```

The first group has six entries and the second has fourteen. Two IDs carry a date suffix, claude-haiku-4-5-20251001 and claude-opus-4-5-20251101, and the configuration spells them in full. The only 4-series Sonnet entry is claude-sonnet-4-6.

**One list for both uses.** The service returns invoices as JSON outputs and also calls a ledger tool through strict tool use, where the tool sets `strict: true`. Both take standard JSON Schema under a shared set of limitations, so one schema review serves both.

**Known risk.** Presence on the list doesn't make the models interchangeable. Some rules and limits differ on Claude 5.5 and earlier models, so a schema checked only on claude-opus-5-6 also gets tested on models such as claude-opus-5-5 and claude-sonnet-4-6. An unsupported feature that reaches the Claude API returns a 400 error with details, which our tests record. Where a constraint is unsupported, most SDK helpers can transform the schema.